**Our Claude Desktop policy doesn't sandbox anything; the SSH servers turn it on themselves. Will Desktop notice if it fails there?**

Version 4.16336.0 or later does. Your policy counts as having no sandbox if `allowedEgressHosts` contains `*` and `allowedWorkspaceFolders` is unset. In that case, Claude Desktop reports a sandbox that the SSH host's managed settings turn on but that isn't running.

Locally configured devices are the exception. Claude Desktop skips this check where neither device management, the Enterprise Admin Console, nor a bootstrap server delivers the configuration, and a profile that contains only app-behavior keys doesn't count as delivering it.